Afraid that old conversations would expire, the developer of a meeting-agenda bot on Claude Managed Agents (beta) began writing a job that copies each transcript out the moment a chat goes quiet.

The race he imagines doesn't exist. A Managed Agents session is a stateful resource, and its transcript persists until you delete it. The housekeeping his bot may need runs the other way: if finished agenda chats shouldn't accumulate, something on his side has to delete them.

The data retention status of the feature is worth noting next to this. Managed Agents is not eligible for Zero Data Retention (ZDR). A single exception applies, which is self-hosted Managed Agents under Legacy ZDR. Outside that case, ZDR doesn't cover the bot's sessions.